Version 2.0 or later of the `ant` CLI (`brew install anthropics/tap/ant`) and version 1.0.0 or later of `@anthropic-ai/sdk` are the two version floors to check before setup. Bun and a public HTTPS tunnel, with ngrok as one example, are also required. For Anthropic auth there are two options: an API key from platform.claude.com, or a one-time `ant auth login`. Together these are the requirements of Slack × Claude Managed Agents, the quickstart at `managed-agents/slack` in anthropics/claude-quickstarts.